`sandbox.allowNestedUserNamespaces` is a Claude Code setting added in version 2.1.305. It lets sandboxed commands on Linux create user namespaces, and the changelog names Chromium and rootless podman as cases for it. The changelog also carries a warning: allowing this lets those commands get around the sandbox's file protections.